File checks, a beta part of Inference hooks for Claude Enterprise, use the hook event named `file`. The event fires before a file is stored, so the organization's AI security server (an HTTPS service that returns allow or deny verdicts) can evaluate it first. It applies only in organizations with **Check files** on, and only to files that a file check covers. Coverage is partial: although the checks run on Anthropic's servers, they reach only some uploads on claude.ai.